Setting a small `limit` on the Claude API's beta endpoint `GET /v1/organizations/rate_limits` can leave some rate-limit entries out of the first response. To collect the rest, take the opaque cursor from that response and pass it in the next request, repeating until the cursor comes back `null`. The cursor is read from the `next_page` response field and sent through the `page` query parameter, as with the shell variable `CURSOR` here.

```bash
curl "https://api.anthropic.com/v1/organizations/rate_limits?limit=3&page=$CURSOR" \
    -H 'anthropic-version: 2026-10-21' \
    -H "Authorization: Bearer $ANTHROPIC_API_KEY"
```